To bring the Zoom Video SDK into a React Native project, a developer starts by adding Zoom's wrapper package from npm. That instruction opens the React Native Video SDK setup guide of the partner-built Zoom plugin, which is published in Anthropic's knowledge-work-plugins repository on GitHub. The package to add is named `@zoom/react-native-videosdk`, and the command is `npm install @zoom/react-native-videosdk`.